Fewer nurses' schedulers seem to be reaching the rostering system through Claude, according to a tile on a staffing company's operations screen. Nobody has reported a broken integration.

The tile reads Get Connector Usage in the Claude Enterprise Analytics API. As of November 20, 2026, `individual_auth_distinct_user_count` and `managed_auth_distinct_user_count` could leave out some users of chats reached by that day's session counting change, the new rule for when a chat in Chat and Cowork unified counts as a session. Both could therefore be lower. Other counts from the connector, skill, and plugin usage endpoints could be higher or lower.

A fix reported on November 23, 2026 brought most of those users back into the two counts for most organizations. It applied to data for November 19, 2026 (UTC) and later, so the developer should pull those days again. Earlier days were not recounted.